**Can I try Claude for commerce before wiring up my own data? I sell ordinary retail goods.**

Yes. Every vertical example in the open-source Claude for commerce blueprint is runnable and pairs a customer storefront with a merchant portal, both over fictional data.

Retail is the example closest to your case. Its storefront demonstrates search, comparison, plans, cart, checkout, and memory using the built-in components. In the merchant portal you will find a daily digest, staged restocks and listing fixes (proposed changes that wait for a person's approval), and the analysis delegate. That delegate is the optional component that runs read-only queries under a time and size budget, and in the retail example it works over a SQL view.